**Confirming that a credential was stored in a Managed Agents vault**

An HTTP 200 status with a JSON object in the body tells a developer that a new credential now sits in a vault. In a static bearer case, that object identifies the credential (`id`, `type`, `vault_id`, `display_name`), records its timestamps (`created_at`, `updated_at`, `archived_at`), and describes its authentication setup and attached key-value data (`auth`, `metadata`). The call that produces this result is Create a Credential in the Claude API's Managed Agents beta, requested with `anthropic-beta: managed-agents-2026-04-01`:

```
POST /v1/vaults/{vault_id}/credentials
```